The gateway team at an insurance company repointed the route `acme-claude-sonnet-4-6` to a newer model but kept the old name to avoid updating scripts. The desktop administrator then declared the newer model in `behavesAs`, the `inferenceModels` field that names the Claude model behind an ID. Sessions still act as though nothing moved.

In Claude Desktop on third-party (3P), a version inside the ID wins. Whatever `behavesAs` says, sessions treat both `acme-claude-sonnet-4-6` and `acme-claude-sonnet-4.6` as Claude Sonnet 4.6 (before Claude Desktop 4.16336.0, the dotted form is treated as Claude Sonnet 4). When an ID contains a Claude model version, set `behavesAs` to that same model. When the ID routes to a different model, use an ID without a version:

```json
{
  "inferenceModels": [
    { "name": "acme-claude-sonnet", "behavesAs": "claude-sonnet-5" }
  ]
}
```